`/setup-zoom-mcp` is the slash command that runs the setup-zoom-mcp skill in the partner-built Zoom plugin for Claude. Its usage line is:

```text
/setup-zoom-mcp $ARGUMENTS
```

The text that takes the place of `$ARGUMENTS` is described by the argument hint in the skill's frontmatter, which reads "<AI workflow or MCP use case>". The user therefore follows the command with the workflow or use case to be planned.